A volunteer contributor is writing a helper for the Anthropic C# SDK that must interpret a payload in order to do its job. She has reached the branch where the payload has a shape the helper can't make sense of, and she isn't sure what to throw.

CLAUDE.md in `anthropics/anthropic-sdk-csharp` assigns this case to `AnthropicInvalidDataException`, the type for data that doesn't fit the models. It covers JSON that won't deserialize, a failed `Validate()`, an absent required field, and a wire shape a helper can't interpret. It is the exception type that the SDK's hand-written code throws most, and it derives from `AnthropicException`. One caution applies: API responses can contain enum values, block types and fields this SDK version doesn't model, and CLAUDE.md says to pass those through untouched instead of throwing, especially in streaming and middleware code.